**Can one API call add a batch of tag values?**

A batch of codes can't go onto a Claude Enterprise project tag key's list in a single Admin API call. In this beta API, every add-value request carries exactly one value, so adding `CC-4410` and `CC-2075` to `cost_code` takes two requests. For a long list of codes, ask an organization owner to load them together by importing a CSV file from the tags page in claude.ai, `https://claude.ai/admin-settings/tags`.